Submit, wait, read: a nightly PHP script that sends many prompts through the Claude API's Message Batches API follows those three steps, and the Claude PHP SDK has one call for each. Submitting is `$client->messages->batches->create(requests: [...])`. Waiting means calling `$client->messages->batches->retrieve($batch->id)` repeatedly until the batch's `processingStatus` is `'ended'`. Reading comes last, through `$client->messages->batches->resultsStream($batch->id)`.

```php
$batches = $client->messages->batches;

$batch = $batches->create(requests: $requests);           // submit
do {
    sleep(60);
    $current = $batches->retrieve($batch->id);            // wait
} while ($current->processingStatus !== 'ended');

foreach ($batches->resultsStream($batch->id) as $entry) { // read
    echo $entry->customID, "\n";
}
```